**Q: I'm writing a Claude Code slash command that lets someone tick the libraries their project needs. Is there an example to start from?**

Yes. Pattern 5, Dependency Selection, in the interactive-commands reference of the plugin-dev plugin's command-development skill (anthropics/claude-plugins-official) does this. It uses AskUserQuestion, the tool that presents choices to the user while a command runs, with `multiSelect: true` so the user can pick any combination.

```markdown
---
description: Select dependencies with multi-select
allowed-tools: AskUserQuestion
---

Use AskUserQuestion with multiSelect:

Question: "Which libraries does your project need?"
Header: "Dependencies"
multiSelect: true
Options:
  - React (UI framework)
  - Express (Web server)
  - TypeORM (Database ORM)
  - Jest (Testing framework)
  - Axios (HTTP client)
```

For each library selected, the example command then adds it to package.json dependencies, generates sample configuration, creates usage examples and updates documentation.